**The script succeeded. What's left before launch?**

The maintainer of a community theater's ticket-help agent has just rerun `keep-names.sh`, the script that records database and volume names for self-hosted Claude Managed Agents, and copied `.env` and `compose.config.yaml` into the new Docker Compose directory. He is about to switch to that directory and bring the stack up.

Two things come first. The copies replaced the new directory's files, so any edits made there for the new release are gone. Redo them in each file that was overwritten.

Next, continue from the old Compose directory with the upgrade's "Start the new release" step. The old stack was started so that the script could read its containers, and that step stops the old stack first.